# Troubleshooting: looking in the wrong place during a Claude Code rollout

These entries cover planning mix-ups that a platform team can run into while setting up Claude Code for an organization.

**Symptom: nobody can say where server-managed settings originate.**
Server-managed settings for Claude Code are provided from the Claude admin console. An administrator working on them should start there.

**Symptom: one team has useful skills and hooks, and the rest of the organization does not.**
This is a distribution gap. Claude Code skills and hooks reach an entire organization through plugins and private marketplaces, so the rollout plan needs a step for those two mechanisms after the hooks and skills themselves.

**Symptom: the plan is unclear about which platforms enterprise deployment includes.**
Three are covered for Claude Code: Amazon Bedrock, Vertex AI and Microsoft Foundry. Enterprise network configuration is a separate topic that follows deployment in the rough rollout order of the Claude Academy AI-native SDLC (software development lifecycle) playbook.

**Symptom: the plan says "add monitoring" without naming a mechanism.**
Monitoring for Claude Code uses OpenTelemetry. An analytics dashboard exists as well, and the playbook lists the two together as one stage, placed after enterprise network configuration. Name both in the plan so that the stage has concrete items to set up.